**Which Zoom Video SDK call changes the RTMS app status on a session?**

Use `PATCH /videosdk/sessions/{sessionId}/rtms_app/status`. RTMS stands for Realtime Media Streams, and this endpoint updates the RTMS app status for the session identified by `sessionId`. Its operation ID is `updateSessionRtmsAppStatus`, and the Video SDK inventory in the partner-built Zoom plugin for Claude files it under the Sessions tag. The path segment is `rtms_app`, written with an underscore, and the method is PATCH.